The Blender connector lets Claude find the heaviest objects in a Blender scene when render times are long. For each mesh, Claude can report the polygon count alongside how large the mesh appears in the active camera's final render. It can sort the results by polygon count and flag meshes that are heavy but small on screen. The connector runs with Claude Desktop and Blender on one machine.